A logistics company runs its shipment-tracking assistant on Amazon Bedrock, while a sister team builds on Microsoft Foundry. Both must answer drivers in Spanish, Arabic and Hindi, and the lead developer worries that handling other languages is a preview offered on only one cloud.

Claude's multilingual support, its ability to read and write languages other than English, has stable status on all of these platforms:

- Claude API
- Amazon Bedrock
- Amazon Bedrock (bedrock-runtime)
- Claude Platform on AWS
- Claude Models on Google Cloud (Anthropic managed)
- Claude Models on Google Cloud (Google managed)
- Microsoft Foundry

Neither team has to change platforms to serve those drivers. On each platform, multilingual support comes through the Messages API, where it is always on and covers all models, so there is nothing to enable.